Anthropic might audit the records behind a customer's zero data retention (ZDR) eligibility when a company's terms require such records. The company tells Anthropic that it holds them, and that it established eligibility in the way its terms require, through one action. That action is marking the customer as eligible on their user profile in the Claude API.